The beta namespace of the Claude SDKs is the route for requests that use `computer_20251124` or `computer_20250124`, the earlier beta versions of the computer use tool. The required beta header is passed through a setting whose spelling depends on the language:

| SDK | Setting |
| --- | --- |
| C#, Go | `Betas` |
| Java | `.addBeta()` |
| Rust | `.add_beta()` |
| Other SDKs | `betas` |

The value is `computer-use-2025-11-24` or `computer-use-2025-01-24`, matching the version. Parameters for both versions are described in the beta Messages API reference.